`client.Skills.New` and `client.Skills.Get` create and retrieve a skill in the Anthropic Go SDK. `New` takes an `anthropic.SkillNewParams` value and sends POST /v1/skills. `Get` takes the skill ID as a string plus an `anthropic.SkillGetParams` value and sends GET /v1/skills/{skill_id}. Both methods have the return type `(*anthropic.Skill, error)`.

```go
// Signatures
client.Skills.New(ctx context.Context, params anthropic.SkillNewParams) (*anthropic.Skill, error)
client.Skills.Get(ctx context.Context, skillID string, query anthropic.SkillGetParams) (*anthropic.Skill, error)
```